Most of a team's Claude API bill may come from one or two heavy call sites, and those are where a lower effort setting or a different model would matter most. To size the opportunity, the team maps those concentrations of spend onto the tradeoff curves Anthropic publishes on its Cost Optimization page. Only an eval can reveal what the change does to quality, so the estimate keeps a low end and a high end. This range is the effort/model ceiling.